**Side effects of a merge on nearby tasks**

Giving one agent the tools of two can affect work outside the merged chain. A task that once called just one subagent might slow down or pick up unnecessary calls, and an agent running ahead of or behind the pair might stop receiving its usual inputs. Tasks that now take a different route appear under "Paths that changed" when `compare.py` compares variants. Anthropic's single-agent-loop-kit asks Claude to look for these effects in step 2, calling the check "Read the neighbours' tasks".